A trailing `Z` or `+00:00` is what gives a timestamp its explicit UTC offset, as in `2024-03-01T00:00:00Z` and `2024-03-01T00:00:00+00:00`. Timestamps sent to the Claude Platform Compliance API should be RFC 3339 values written this way. Dropping the offset breaks a call to `GET /v1/compliance/apps/sessions/local`, the list of sessions running on users' machines. That endpoint rejects the request with HTTP 400 and the message `created_at.gte: Input should have timezone info`.